**JetBrains IDE terminal 2025.2 and Claude Code scrolling**

Version 2025.2 of the JetBrains IDE terminal has scroll-wheel bugs that generate spurious arrow keys and events in the wrong direction. In fullscreen rendering, a research-preview mode of the CLI, Claude Code detects these bugs at runtime and mitigates them automatically. If it finds the bug, it shows a hint the first time you scroll. Upgrading to 2025.3 or later gives the best scroll experience.